**Why ASM data gets flattened, and what a flat table keeps**

The Bio-Research plugin in Anthropic's knowledge-work-plugins GitHub repository includes a skill called instrument-data-to-allotrope. One of its reference files is a flattening guide, which explains how to convert ASM JSON, a nested format for instrument data, into flat 2D tables such as CSV files. The resulting tables are meant for import into a LIMS (laboratory information management system), for spreadsheet analysis or for data engineering pipelines.

The guide describes ASM as semantically rich but hierarchical. Many systems need flat tables instead, and the guide lists four such uses: LIMS import (it names Benchling, STARLIMS and LabWare), Excel/CSV analysis, database loading and quick visual inspection.

One principle governs the conversion: each measurement becomes one row. Metadata that ASM stores higher in the hierarchy, such as the analyst, the measurement time and the instrument details, is repeated on every row. If two samples were measured by the same analyst on the same instrument, both rows carry that analyst's name and that instrument's serial number.

Some information is dropped on purpose. The flattening omits top-level ASM metadata, including `$asm.manifest`, which holds the model version and schema URIs. It also omits root-level fields that sit outside the technique aggregate document, the container for one technique's data, such as `cell-counting-aggregate-document`. The stated reason is to keep the output focused on experimental data. For users who need schema version tracking for compliance or audit purposes, the guide suggests two remedies: store the original ASM JSON alongside the flattened CSV, or modify the flattening script so that it includes these fields.